**Worked Example: Styling One Slide with Ocean Depths**

Suppose a slide has a title, a short paragraph, one figure that must stand out and a thin divider line. The slide is to follow Ocean Depths, a theme from the theme-factory skill in Anthropic's anthropics/skills repository. The theme file assigns a role to each color and font, so each element can be matched to a role in turn.

1. **Background.** Deep Navy, `#1a2332`, is the theme's primary background color, so it fills the slide.
2. **Title.** Ocean Depths sets headers in DejaVu Sans Bold. The color is Cream, `#f1faee`, which the theme uses for text.
3. **Paragraph.** Body text takes DejaVu Sans, also in Cream.
4. **Key figure.** Highlights and emphasis belong to Teal, `#2d8b8b`, so a Teal highlight marks the number that the audience should notice first.
5. **Divider.** A thin line is a lighter element, and the theme reserves its secondary accent, Seafoam `#a8dadc`, for lighter elements.

Cream has a second job in this theme. The file's entry for it reads:

```markdown
- **Cream**: `#f1faee` - Text and light backgrounds
```

If a later slide in the same deck needs a light background, Cream is the color that Ocean Depths provides for it, while Deep Navy remains the primary background. The fonts stay the same on either kind of slide: DejaVu Sans Bold for headers and DejaVu Sans for body text.